**Why OIDC event counts differ from request counts**

The Claude Code agent proxy caches short-lived identity tokens and exchanged credentials, and a request served from either cache adds no corresponding entry to the Claude API's `GET /v1/compliance/activities`. Detail for individual requests is found in the agent proxy network events. Each fresh token issued for an anthropic_oidc credential yields one `ccr_agent_proxy_anthropic_oidc_token_minted` event. Trading such a token for short-lived credentials in the organization's own cloud happens for exchange targets like "aws" and "gcp" but never for "direct", and each exchange call yields one `ccr_agent_proxy_anthropic_oidc_token_exchanged` event.